**Read-only access isn't enough to send a message**

A quiz generator for a language school is denied permission the first time it calls Claude. The developer is puzzled, because an administrator did grant its service account a Claude role: `roles/claude.viewer`.

For Claude Models on Google Cloud (Anthropic managed), a permission error on the first API call calls for two checks. First, `claude.googleapis.com` must be enabled on the project being called. Second, the caller must hold `roles/claude.user` or `roles/claude.admin` on that same project. The viewer role is read-only, so the second check fails here. This grant fixes it:

```bash
gcloud projects add-iam-policy-binding my-project-id \
  --member="serviceAccount:my-app@my-project-id.iam.gserviceaccount.com" \
  --role="roles/claude.user"
```

If an immediate retry still fails, she should wait briefly. A new grant, like a newly enabled service, can take a moment to apply.